The design for a karaoke app has singers staying logged in on a laptop and a phone, each holding its own long-lived renewal credential. In testing, logging in on the phone breaks renewal on the laptop.

This is expected behavior for signing in with Claude, a Beta Service. A new sign-in can end the person's earlier tokens, including tokens on another device. It applies if both sign-ins have `offline_access` and only sign-in scopes (`openid`, `email`, `profile`, `offline_access`).

The timing differs by token. The earlier refresh token stops working at the code exchange, when the new authorization code is traded for tokens. The earlier access token stops within a few minutes. The karaoke app can't count on two devices each keeping a working refresh token for the same singer under those conditions.